**Which raw log entries should a verifier refuse?**

Code that parses raw entries, called leaves, from the beta Access Transparency transparency log of the Claude Compliance API must refuse two kinds. One has a `type` other than `cmek_preserve` or `anthropic_access`. The other starts with a schema marker that the code does not recognize. These checks apply, for instance, when reading an entry bundle from `GET /v1/compliance/transparency_log/tile/entries/{index}`. An added field, an added event type, or a changed rule always arrives with a new marker, which is the leaf's version byte.